Output files from 40+ types of lab instrument can be converted, through a Claude plugin, into one target format: Allotrope Simple Model. A researcher who has instrument output and wants it in Allotrope Simple Model format can do that conversion with Bio Research, the plugin for life science researchers listed in the Claude marketplace.